**Why `--plugin-dir` or `addPlugins` is refused on a managed machine**

A developer launches Claude Code with `--plugin-dir`, `--plugin-url`, or `--agents` and the flag is rejected. Folders listed in `CLAUDE_CODE_PLUGIN_DIRS` and the Agent SDK `plugins` option meet the same rejection when the session starts, and an Agent SDK application that supplies plugin folders partway through a session using `addPlugins` is turned down too. One managed setting accounts for all of these: `disableSideloadFlags`.